**Is Claude API compaction only for the newest Opus? We run Sonnet 4.6.**

Sonnet 4.6 is covered. Compaction, the beta Claude API feature that summarizes earlier conversation context server-side when input tokens reach a trigger (150K by default), is available on these models:

- Fable 5, 5.1 and 5.2
- Mythos 5, 5.1 and 5.2
- Opus 4.6 and later
- Sonnet 4.6 and later

That makes 4.6 the starting version for both the Opus and Sonnet families, and a newer model such as `claude-opus-5-6` falls within the Opus range. Because the feature is in beta, TypeScript SDK requests go through `client.beta.messages.create` with the `compact-2026-01-12` beta.